**Why are my unpushed commits missing from a new Claude Code worktree?**

I thought a worktree always started from whatever branch I'm on, but mine looks like the remote default branch.

In Claude Code that's the default behavior, and `worktree.baseRef` controls it. The setting picks the ref that new worktrees branch from and has two values. `"fresh"`, the default, branches from `origin/<default-branch>`, which gives you a clean tree that matches the remote. `"head"` branches from your current local `HEAD`, so unpushed commits and feature-branch state come along.

To get what you expected, add this to any Claude Code settings file:

```json
{
  "worktree": {
    "baseRef": "head"
  }
}
```